**The contiguous-window rule for thinking blocks**

The preserved-thinking check in the Claude API, used on models such as Claude Fable 5.1 and Claude Opus 5.5 to validate replayed thinking, accepts only a contiguous window of the original thinking blocks. Adjacent blocks in a turn count as one. A client may drop a run from the front (oldest first, or after a compaction block, the oldest after it), a run from the back, or both. Removing a block from the middle, or reordering blocks, fails the block after the gap and every one after that.